`ANALYST_AGENT` and `ANALYST_ENV_ID` are the Python variables through which the Claude Cookbook's Slack data analyst bot points at existing Claude Managed Agents resources. `ANALYST_AGENT` holds an agent ID and a version converted to an integer, while `ANALYST_ENV_ID` holds an environment ID. Because the bot reuses these rather than creating a new agent and environment, it avoids re-provisioning on every restart.

```python
ANALYST_AGENT = {
    "id": os.environ["ANALYST_AGENT_ID"],
    "version": int(os.environ["ANALYST_AGENT_VERSION"]),
}
ANALYST_ENV_ID = os.environ["ANALYST_ENV_ID"]
```